**Latency and Claude Haiku 5.5: what the rating means and what you control**

Each current Claude model carries a comparative latency label. The label is a ranking within the lineup, not a measurement in seconds. Claude Opus 5.6 and Claude Fable 5.2 are Moderate, Claude Sonnet 5.6 is Fast, and Claude Haiku 5.5 holds the top position, Fastest. That fits its purpose: released October 7, 2026, under the ID `claude-haiku-5-5`, it is built for latency-sensitive, high-volume tasks such as extraction, routing, classification, and subagent work, taking text and images in and returning text.

Three variables determine the delay that a user actually experiences.

*Prompt length* is the first. A support ticket and a whole archive of tickets are different workloads even on the same model.

*Output length* is the second. Through the synchronous Messages API, a Claude Haiku 5.5 response can run to 128K tokens, although a routing label needs only a few. Work that demands more belongs on the Message Batches API, where the `output-300k-2026-03-24` beta header raises the limit to 300K tokens as a beta feature. That header does the same for Claude Opus 4.6, Claude Opus 4.7, Claude Opus 4.8, Claude Opus 5, Claude Opus 5.5, Claude Sonnet 4.6, Claude Sonnet 5, and Claude Sonnet 5.5.

*Thinking effort* is the third. With adaptive thinking, Claude Haiku 5.5 decides for itself how much to think, and the effort parameter steers that decision from a Claude API default of `medium`. The manually set `budget_tokens` value of extended thinking is a control found on earlier models.